"Recommended tools" is the part of a WebMCP Evaluator build plan that lists tools to add to a page. WebMCP Evaluator is a plugin in the Claude marketplace that reviews one public HTTPS page and plans how to make it ready for AI agents. Each recommendation is tied to something found on that page: a link, a form, or a registered tool, meaning a WebMCP tool the page already registers.